**Q: I've ended up with separate participant-refresh logic in three handlers of my Flutter Zoom Video SDK app. Would it be better to merge them into one?**

Yes. The Flutter Video SDK guidance in the partner-built Zoom plugin, part of the anthropics/knowledge-work-plugins GitHub repository, recommends it directly: "Keep one code path for participant list refresh to avoid state drift." State drift here means that the app's state gradually falls out of step, which is the risk the single path is meant to avoid.

The plugin's remote media rendering pattern refreshes the participant list and rerenders on both `onUserJoin` and `onUserLeave`. Following the recommendation, those handlers would call the same refresh routine instead of each carrying its own version.